At a print shop, Rosa maintains a Model Context Protocol (MCP) server that sends jobs to a laser cutter. Once a cut has started, her code has no way to halt it. She worries that her server is breaking the protocol whenever a client's stop message arrives too late or names a job she has no record of.

It is not. Under MCP version 2026-07-28, a server MAY ignore a cancellation notification (`notifications/cancelled`) in three cases: the referenced request is unknown, processing has already completed, or the request cannot be cancelled. Rosa's running cut fits the third case, a finished job fits the second, and an unrecognized ID fits the first.

Outside those cases, for a job still waiting in her queue for example, the server SHOULD stop processing, free associated resources and send no response.